Rockhopper MCP supports reviewing changes to a file before sign-off. Through an AI assistant, a reviewer can see exactly what changed between versions, with detail down to the individual cell. The same view indicates who or what made each edit, distinguishing a person from an AI agent. Rockhopper names this as one of the uses on its listing in the Claude marketplace.